**`model` and `usage.iterations` after a fallback answer**

The top-level `model` field of a Claude Messages API response holds the fallback model's ID when server-side fallback (beta) ends with that model answering. `usage.iterations` then lists both attempts: the requested model's as type `message`, and the fallback model's as type `fallback_message`. Every entry reports its own model and token counts, as here, where `FALLBACK_MODEL_ID` stands for the fallback model's ID:

```json
{
  "type": "fallback_message",
  "model": "FALLBACK_MODEL_ID",
  "input_tokens": 412,
  "output_tokens": 264,
  "cache_read_input_tokens": 0,
  "cache_creation_input_tokens": 0
}
```